"Japan's leading legal platform" is how a Claude marketplace listing describes Bengo4.com. The phrase appears because Bengo4.com is named there as the developer of an MCP server that connects Claude to a Japanese legal database holding statutes, case law, books and guidelines. That server is the Legal Brain Agent MCP server, known in Japanese as 「LegalBrain エージェント」, offered as a plugin for Claude.